**Q: I used `Edit(src/*)` in Claude Code with a single star so it would cover only files directly in `src`. Why did it match `src/deep/a.ts`?**

Claude Code's `Read` and `Edit` rules follow gitignore pattern syntax. You're right that `*` matches within a single path segment (it can appear at any position in the pattern), while `**` is the wildcard that matches across directories.

A second rule explains your result: a pattern that matches a directory also matches the files under it. In `Edit(src/*)`, the `*` matches the segment `deep`, so the rule matches the directory `src/deep/`, and with it `src/deep/a.ts`. The single star didn't cross a directory boundary. It matched a directory, and that directory's contents were included.